**`--aws-sigv4` for Update Agent**

The curl option `--aws-sigv4` signs a request with AWS Signature Version 4 (SigV4), which is how an Update Agent call to Managed Agents (beta) is signed on Claude Platform on AWS. It is paired with `--user`, which supplies the access key ID and secret access key:

```bash
--aws-sigv4 "aws:amz:$AWS_REGION:aws-external-anthropic" \
--user "$AWS_ACCESS_KEY_ID:$AWS_SECRET_ACCESS_KEY"
```

The last segment of the signing string, `aws-external-anthropic`, is the service name used for the signature.